Claude Science has moved into Claude, and its standalone desktop app has closed. Users now turn Claude Science on inside Claude instead of running a separate desktop program. Anyone who worked in the old app can bring that work over by adding it to Claude at claude.ai/move-claude-science, and a migration FAQ covers the move.